Can a few words that change on each call really cost an entire cached conversation? On the Claude API they can, if they come early. Anthropic saw every request rewrite the full conversation to the cache when just 25 tokens of varying text led the system prompt. The cache read survived once those tokens were relocated to close out the newest user turn. The text in question was a status line, and the mechanism it defeated was the byte-exact prefix match used by Claude's prompt cache.